**Where the token and the proxy config enter the tunnel stack**

Two inputs go to two different containers in the programmatic-access Docker Compose setup for Claude Platform MCP tunnels (research preview). The host file `./config/mcp-proxy.yaml` appears read-only at `/etc/mcp-gateway/config.yaml` in the `mcp-proxy` service, next to `./data:/data:ro`. The tunnel token arrives as the `TUNNEL_TOKEN` environment variable in a second service, which runs:

```yaml
command: tunnel --no-autoupdate run --url http://localhost:8080
network_mode: "service:mcp-proxy"
```

That service is `cloudflared`, and sharing the proxy's network namespace is what makes its localhost URL resolve to the proxy.